**I'm new to these teacher skills. After the differentiation skill runs its render script, how is Claude meant to know the files actually came out properly?**

The k12-lesson-differentiation skill, in Anthropic's anthropics/k12-teacher-skills repository, includes a check right after rendering on its Word path. Claude is told to list `$OUTPUT_DIR`, the directory the script writes into, and confirm that every document has both its `.docx` file and its `.html` file. If either one is missing or tiny, Claude reruns the script with the same command:

```bash
bash scripts/render_all.sh differentiation.json "$OUTPUT_DIR"
```

The check covers all four documents: the teacher plan and the worksheets for groups A, B and C.